The current `assistant` turn's thinking block always counts toward the context window on the Claude API. After a tool use cycle ends, a new `user` turn outside that cycle leads Claude to generate a new thinking block and continue from there. Even on a model that strips previous thinking blocks, such as Claude Haiku 4.5, this new block occupies space, since stripping concerns thinking from previous turns.